Strategic planning and decision support, research and analysis projects, dynamic customer interactions that span multiple systems, and complex problems needing diverse expertise are best handled by multi-agent systems. Parallel workflows suit other conditions: a risk assessment needs diverse viewpoints, analyses are independent enough to run at once, several perspectives raise quality, or speed outweighs coordination overhead. Anthropic makes these recommendations in the pattern selection guide of "Building Effective AI Agents."